The Board Summary Skill is a Claude Cowork workflow used by the venture firm Airtree after board meetings. It cross-references notes captured during the meeting with the prep documents to identify which items were covered and which are outstanding. Its two key outputs are a Slack summary and a detailed meeting record. When the user says "Send," a summary of roughly 250 words goes to a Slack channel. The meeting record acts like an analyst agent: it updates the board prep with everything learned and saves it to the relevant Google Drive folder.